**My React Native app fails the instant it tries to join a Zoom Video SDK session. That has to be a camera or microphone permission problem, doesn't it?**

Probably not, going by the fast decision tree in the Video SDK React Native runbook of the partner-built Zoom plugin for Claude (anthropics/knowledge-work-plugins). There, a join that fails immediately points to an invalid or expired token, or to a session field mismatch. Check the session JWT token that your backend generated, then check the session fields: `sessionName`, `userName` and role type. The decision tree associates permission or device problems with a different symptom, media state that is stuck.